The `.ListAutoPaging()` methods of the Anthropic Go SDK iterate through the items on all pages of a paginated Claude API list endpoint, fetching more pages as needed. The returned iterator advances with `Next()`, yields the item with `Current()`, and reports any failure through `Err()`, which is checked once the loop ends. This example lists message batches:

```go
iter := client.Messages.Batches.ListAutoPaging(context.TODO(), anthropic.MessageBatchListParams{
	Limit: anthropic.Int(20),
})
for iter.Next() {
	messageBatch := iter.Current()
	fmt.Println(messageBatch.ID)
}
if err := iter.Err(); err != nil {
	panic(err.Error())
}
```